`file_id`, the field that points a Messages API content block at a file in the Claude Files API, can hold the same value in any number of separate requests. Below, `uploaded` is the result of one `client.files.upload` call for `contract.pdf`, and each question gets its own request.

```python
for question in questions:
    response = client.messages.create(
        model="claude-opus-5-6",
        max_tokens=16000,
        messages=[{
            "role": "user",
            "content": [
                {"type": "text", "text": question},
                {"type": "document", "source": {"type": "file", "file_id": uploaded.id}},
            ],
        }],
    )
```

The upload is free, while file content used in messages is billed as input tokens. Python SDK 0.124.0 or later is required, with no beta header, and the Files API is not on Amazon Bedrock or Google Vertex AI.